To see who still hasn't answered an invitation to a Claude Enterprise organization, ask the Admin API for pending invites only by adding `statuses[]=pending`, and repeat `statuses[]` to include another state. Without a filter, the results mix `pending`, `accepted` and `expired` invites, ordered from most recent. The endpoint is `GET /v1/organizations/invites`, which takes a key with `read:members`; its Python SDK form is:

```python
invites = client.organization.invites.list(limit=20)
```